**Shell token from one organization, saved login from another**

A Claude Code user may have a saved login that belongs to another organization while the current session runs on `CLAUDE_CODE_OAUTH_TOKEN` supplied by the shell. Starting with the December 4, 2026 release, version 2.1.337, two actions rejected a session in that state. One was the `/background` command, and the other was pressing the left arrow key, ←.